**`anthropics/claude-quickstarts` and its browser driver**

`anthropics/claude-quickstarts` is a GitHub repository whose `browser-toolset` directory contains an example driver for the SDK's browser toolset, the beta class in Anthropic's Python and TypeScript SDKs. The driver is minimal, is written in Python and TypeScript, and controls Chromium through the Chrome DevTools Protocol. It is meant for reading and isn't production code.

```
https://github.com/anthropics/claude-quickstarts/tree/main/browser-toolset
```